Why would a caption writer for a stock-photo marketplace work on Opus 4.8 and break on Fable 5.1 with an identical request? The request includes the switch that turns Claude's reasoning off:

```json
"thinking": { "type": "disabled" }
```

On the Claude API, Opus 4.8 and Opus 4.7 accept this value. Fable 5, Fable 5.1 and Fable 5.2 do not, and they answer it with a 400, which is not a retryable error. The fix for the Fable models is to omit the `thinking` parameter entirely, with the key absent from the request body.

If the caption writer keeps serving both families, it can add the `disabled` setting only when the target is Opus 4.8 or Opus 4.7, and send no `thinking` field to Fable 5, 5.1 or 5.2.